**Q: How much of Brex's expense work does Claude automate, and how much time does that save?**

Anthropic's customer case study on Brex gives two headline numbers. Claude helps Brex, the corporate card and spend management platform, automate 75% of expense transactions. It also helps save Brex's customers 169,000 hours per month on expenses and accounting through automation. The hours are a monthly figure for time saved by Brex's customers, and they cover accounting work as well as expenses. Brex gets these results with Claude deployed in Amazon Bedrock on AWS.